After Claude Code creates a plugin release tag, it prints a line such as `Created tag formatter--v1.0.0`, followed by either `Pushed to origin` or a push command that you run by hand. Getting the tag onto a remote in the same step takes the `--push` flag of `claude plugin tag`. To target something other than the default remote, `origin`, add `--remote <name>`. Should the push fail, expect an error exit, with the tag already created in your local repository.

```bash
claude plugin tag --push --remote origin
```